**Q: I'm mapping out who's who for our Claude Platform OAuth integration. How many Claude organizations are involved, and who counts as an administrator?**

A Claude organization is an organization account with Anthropic. Your company has one, and every customer that links its organization for billing has its own. With three linked customer organizations, that makes four in total: yours plus theirs.

An administrator is a member of a Claude organization who holds either the Admin role or the Billing role. A member of a customer's organization with the Billing role is therefore an administrator in this sense, just as a member with the Admin role is. Both definitions apply only to Claude Platform OAuth, which is a beta service whose behavior can change.